**Q: I've got the flat parts of `spend_summary` covered for the Claude API's spend limit increase request list. What are the shapes of `auto_raise`, `scope` and `source`?**

All three are objects in the example response for `GET /v1/organizations/spend_limit_increase_requests`. `auto_raise` holds `expires_at`, `reverts_to` and `spend_limit_increase_request_id`. Both `scope` and `source` appear with `type` set to `"user"` plus a `user_id`.

```json
{
  "auto_raise": {
    "expires_at": "2019-12-27T18:11:19.117Z",
    "reverts_to": {"amount": "50000", "type": "amount"},
    "spend_limit_increase_request_id": "spend_limit_increase_request_id"
  },
  "scope": {"type": "user", "user_id": "user_01WxYzAbCdEfGhJkMnPqRsTu"},
  "source": {"type": "user", "user_id": "user_01WxYzAbCdEfGhJkMnPqRsTu"}
}
```

`reverts_to` is itself nested one level deeper, with its own `type` of `"amount"` and an `amount` given as a string. These are sample values from the example.